The Archive Federation Rule endpoint of the Claude API (beta), `POST /v1/organizations/federation_rules/{federation_rule_id}/archive`, requires an OAuth access token that carries the `org:admin` scope. Such a token comes either from a workload identity federation rule or from this login command:

```bash
ant auth login --scope org:admin
```

Admin API keys are not accepted by this endpoint. A federation rule, the object being archived, is an authorization rule that binds an external OIDC identity to Anthropic.